A `ValueError` while creating the Amazon Bedrock client, after upgrading the Anthropic Python SDK from `0.x` to v1, can mean that no AWS region was found. Earlier releases logged a warning and fell back to `us-east-1`, and v1 has no such fallback. Export the `AWS_REGION` environment variable, configure the region in your AWS profile, or give `aws_region=` directly to `AnthropicBedrock`.

```python
# Before (0.x): implicitly us-east-1 if nothing was configured
client = AnthropicBedrock()

# After (v1)
client = AnthropicBedrock(aws_region="us-east-1")
```